**Five wrong assumptions about Compliance API 400 errors**

Each belief below concerns Claude Platform's Compliance API. Remote sessions run in the cloud, and local sessions run on users' machines.

**"Any project can go in `project_ids[]`."** On `GET /v1/compliance/apps/sessions/remote`, the filter works only for projects in the new projects experience. A classic project's ID is refused with a 400. For such a project, list with no project filter and compare each session's `claude_project_id`, bearing in mind that the unfiltered list omits some sessions.

**"I can ask for sessions updated between two times."** The remote session list has `updated_at.gte` and `updated_at.gt` but no `updated_at.lt` or `updated_at.lte`. The two lower bounds are themselves rejected with a 400 `invalid_request_error` unless the request sets `order_by=updated_at`.

**"The file endpoints take any file ID in a chat message."** The endpoints under `/v1/compliance/apps/chats/files/*` take IDs from a message's `files` array and project file IDs, `claude_proj_file_...` included. A message's `generated_files` array holds two ID forms, and these endpoints accept only `claude_file_...`. A `claude_gen_file_...` ID draws `Invalid claude_file_id format`.

**"Every generated file can be deleted individually."** A file whose ID has the `claude_gen_file_...` form cannot be deleted on its own.

**"A smaller page avoids the oversized transcript error."** `GET /v1/compliance/apps/sessions/local/{session_id}/messages` can return a 400 with error code `transcript_page_read_limit_exceeded` for a page of a very large session. Reducing `limit` does not reliably prevent it. When the failing request used `order=desc`, the remedy is to read the session again oldest first, with the client's request timeout set to 5 minutes or longer.